To silence one Datadog monitor, the datadog-api skill in Anthropic's claude-tag-plugins repository recommends a v2 downtime, a scheduled suppression of monitor notifications, that names the monitor through `monitor_identifier.monitor_id`. Cancelling the downtime is the preferred way to unmute. An older route still answers requests even though it has been dropped from the API reference, and the skill marks it as legacy: `POST /api/v1/monitor/{id}/mute` and its counterpart `POST /api/v1/monitor/{id}/unmute`.